Action classification is a stage in the written-consent skill of Anthropic's claude-for-legal corporate-legal plugin, and it happens before any search for precedent. Claude is told to place each action needing board approval in one of two categories. The first is labelled "Routine — direct precedent likely" and includes matters such as officer appointments. The second is labelled "Review flag — major one-off, outside counsel prudent" and includes matters such as M&A transactions.